**Attributing and containing the cost of a fan-out**

An orchestrator agent that fans work out to parallel workers in Claude Managed Agents (beta) raises two cost questions: where the spend went, and what holds the fan-out in check. The guardrail for the second is a session budget. For the first, meter the threads of the multiagent session one by one. Every thread has typed cumulative usage, and the field used for this metering is `usage.list_cost`.